For years, a game developer has had a trick for long quest dialogue: he writes the opening of Claude's answer himself, places it last in the conversation, and lets the model finish it. Before building a new tool around the idea, he needs to know which model will take such a request.

In the Claude API this is assistant-message prefill, a request that ends with an assistant message for Claude to continue. Exactly one model accepts it: Claude Haiku 4.5, a legacy model with the ID `claude-haiku-4-5`. In Python he would set:

```python
MODEL_NAME = "claude-haiku-4-5"
```

Every current model (Claude Opus 5.5, Claude Sonnet 5.5, Claude Fable 5.1 and Claude Haiku 5.5) answers that kind of request with a 400 error. To resume a truncated reply on those models, he sends a new user turn such as "Continue exactly where you left off."